Asking Claude to forward an Outlook email that carries an attachment results in a rejection, and the same happens when sending or drafting a message with a file attached. A user can also run into limits on writes, sends, and recipients, which are applied per user. Both restrictions belong to the write tools in Claude's Microsoft 365 connector, the optional tools that let Claude send, create, or update content.